The `secret_store.kubernetes` settings configure Kubernetes login to HashiCorp Vault for a self-hosted Claude Managed Agents server, and they apply only with `secret_store.type: hashicorp_vault`. `secret_store.kubernetes.role` is required and names the Vault role that the server logs in as. Bind that role to the server's service account. The other two settings have defaults: `secret_store.kubernetes.mount_path` is `kubernetes`, and `secret_store.kubernetes.service_account_token_file` is `/var/run/secrets/kubernetes.io/serviceaccount/token`. The server presents the token at that path on every login.